The upgrade decision for Claude models, meaning whether to upgrade or change the model an application uses, follows four steps:

1. Create benchmark tests specific to the use case. A good evaluation set is the most important step in the process.
2. Run tests with the application's actual prompts and data.
3. Compare the models on accuracy of responses, response quality, and handling of edge cases.
4. Weigh the tradeoffs between performance and cost.